**`SimpleDirectoryReader`, `VectorStoreIndex` and `as_query_engine`**

`SimpleDirectoryReader`, `VectorStoreIndex.from_documents` and `as_query_engine` are the three steps that turn a PDF into a RAG (retrieval-augmented generation) query engine in the Claude Cookbook's LlamaIndex ReAct agent tutorial (March 2024, Python). The reader loads the file, `from_documents` builds the index, and `as_query_engine(similarity_top_k=3)` creates the engine. The tutorial does this separately for the Lyft and Uber 2021 10-K SEC filings, so each document has its own index and engine. The Lyft half looks like this:

```python
from llama_index.core import SimpleDirectoryReader, VectorStoreIndex

lyft_docs = SimpleDirectoryReader(input_files=["./data/10k/lyft_2021.pdf"]).load_data()
lyft_index = VectorStoreIndex.from_documents(lyft_docs)
lyft_engine = lyft_index.as_query_engine(similarity_top_k=3)
```